Your HashiCorp Vault may run its KV version 2 secrets engine at a path other than `secret`, in which case a self-hosted Claude Managed Agents server needs that path in `secret_store.mount`. A Vault Enterprise namespace that holds the mount and login method goes in `secret_store.namespace`. The certificate authority behind Vault's certificate can be supplied as a PEM file through `secret_store.ca_cert_file`. All three are optional under `secret_store.type: hashicorp_vault`. What cannot be skipped is Vault's `https://` URL in `secret_store.address`, plus a single login method chosen from `approle`, `kubernetes` or `token_file`.